Getting every session event in front of the user is the job of the streaming layer in Deal Desk, Anthropic's Claude Managed Agents workshop app in anthropics/cwc-workshops. The finished solution uses server-sent events (SSE) for this, drawing on both `sessions.events.list` and `events.stream`. Encoding, deduplication and the bridging of error events are handled in `lib/sse.ts`, and the route that joins the two API calls is `app/api/stream/[id]/route.ts`.